# How to run breakout rooms from an iOS app with the Zoom Meeting SDK

Breakout rooms let a Zoom host split a meeting into smaller groups. These steps follow the breakout rooms reference in the meeting-sdk skill of the partner-built Zoom plugin for Claude, kept in the anthropics/knowledge-work-plugins repository.

**1. Get the two helpers.** The meeting service's `getCreatorHelper` returns a `MobileRTCBOCreator` (here `boCreator`), and `getAdminHelper` returns a `MobileRTCBOAdmin` (here `boAdmin`).

**2. Create rooms.** Pass a count, or pass a name for a single room. The completion block receives an `NSError`, which tells you whether the call failed.

```objc
[boCreator createBreakoutRoom:3 completion:^(NSError *error) {
    if (error) {
        NSLog(@"Error: %@", error.localizedDescription);
    } else {
        NSLog(@"Rooms created");
    }
}];

[boCreator createBreakoutRoomWithName:@"Engineering" completion:^(NSError *error) {
    // Handle result
}];
```

**3. Manage them with the admin helper.** Use `openAllRoomsCompletion:` to open every room, `assignUser:toRoom:completion:` to place someone, and `closeAllRoomsCompletion:` to close them all.

```objc
[boAdmin assignUser:userId toRoom:roomId completion:^(NSError *error) {
    if (!error) {
        NSLog(@"User assigned");
    }
}];
```

**4. Watch the state.** Adopt `MobileRTCMeetingServiceDelegate` in a class and implement `onMeetingBreakoutRoomStatusChanged:(MobileRTCBreakoutRoomStatus)status`. The status is one of `MobileRTCBreakoutRoomStatusNotStarted`, `MobileRTCBreakoutRoomStatusStarted` or `MobileRTCBreakoutRoomStatusClosed`.

**5. Plan for pre-assigned rooms.** Rooms can also be defined in advance, when a meeting is created through the REST API. The reference flags one limit on these as critical: no API opens pre-assigned breakout rooms automatically, so the host must open them manually when the meeting starts.